**How do the client, key and memory options fit together in Python?**

*I have an environment key and ID for self-hosted Claude Managed Agents. Where does each go when tuning memory sync?*

The key goes to both the client and the worker. This beta setup syncs at most every 10 seconds and only logs deletions:

```python
import asyncio
import contextlib
import os
import signal
from anthropic import AsyncAnthropic
from anthropic.lib.environments import EnvironmentWorker


async def main() -> None:
    environment_key = os.environ["ANTHROPIC_ENVIRONMENT_KEY"]
    environment_id = os.environ["ANTHROPIC_ENVIRONMENT_ID"]
    async with AsyncAnthropic(auth_token=environment_key) as client:
        worker = EnvironmentWorker(
            client,
            environment_id=environment_id,
            environment_key=environment_key,
            workdir="/workspace",
            memory_sync_interval=10,  # seconds
            memory_sync_deletions="log_only",
        )
        task = asyncio.create_task(worker.run())
        loop = asyncio.get_running_loop()
        for signum in (signal.SIGINT, signal.SIGTERM):
            loop.add_signal_handler(signum, task.cancel)
        with contextlib.suppress(asyncio.CancelledError):
            await task


asyncio.run(main())
```

Create `/workspace` before starting, because the working directory must already exist. `worker.run()` runs as an asyncio task, and the `SIGINT` and `SIGTERM` handlers cancel it.